**The Zoom REST API's role in meeting management**

The Zoom REST API is the tool for meeting CRUD (creating, changing, listing and removing meetings) according to the `zoom-mcp` skill in the partner-built Zoom plugin of Anthropic's `knowledge-work-plugins` repository. The skill lists four operations to perform through REST instead of Zoom MCP:

- create a meeting
- reschedule or update a meeting
- list scheduled meetings deterministically
- delete a meeting or occurrence

The current Zoom MCP surface exposes no deterministic tools for these operations.